An intern at a consultancy copies a meeting search from an old snippet that passes `query`, `startDate`, `endDate` and `pageSize`. His reviewer flags all four names and asks him to check them.

The tool reference in the Zoom plugin (anthropics/knowledge-work-plugins) warns against relying on older examples that use those names. The current live schema of the Zoom MCP server uses `q`, `from`, `to` and `page_size`. For the `search_meetings` tool, `q` is the search keyword, `from` and `to` are UTC start and end datetimes, and `page_size` is results per page. His corrected arguments look like this:

```json
{ "q": "onboarding", "page_size": 100 }
```

He can add `from` and `to` the same way. The live MCP `tools/list` response remains the authority on schemas if he needs to verify them.